# How to resume an interrupted Messages API stream with the Python SDK

These steps continue a text reply from Claude Opus 5.5 after its stream broke. They apply to text only, on Claude 4.6 and later models. They run inside the `except` block that caught the interruption. `client` is an `anthropic.Anthropic()` instance, `question` is the user's question, and `partial` is the text that arrived before the break.

**1. Trim the last word.** With one word or less there is nothing to resume, so the error is raised again. `gap` records the space or line break that preceded the removed word.

```python
parts = partial.rsplit(maxsplit=1)
if len(parts) < 2:
    raise
saved, last = parts
gap = partial.rstrip()[len(saved) : -len(last)]
```

**2. Send two user messages and collect the continuation.** The first repeats the question, and the second carries `saved`.

```python
with client.messages.stream(
    model="claude-opus-5-5",
    max_tokens=1024,
    messages=[
        {"role": "user", "content": question},
        {
            "role": "user",
            "content": (
                "Your previous response "
                "was interrupted and ended with "
                f"{saved} Continue from where "
                "you left off."
            ),
        },
    ],
) as stream:
    rest = ""
    for text in stream.text_stream:
        rest += text
        print(text, end="", flush=True)
    end = stream.get_final_message().stop_reason
    if end != "end_turn":
        raise RuntimeError(f"incomplete: {end}")
```

**3. Verify the second stream.** The last three lines above matter because a resumed stream can also fail to finish. Only `"end_turn"` means Claude completed the reply.

**4. Join the parts.**

```python
if not rest:
    reply = partial
elif rest[0].isspace() or rest[0] in ".,;:!?)":
    reply = saved + rest
else:
    reply = saved + gap + rest
```

An empty continuation keeps `partial` unchanged. A continuation that opens with whitespace or punctuation attaches directly, and any other continuation gets `gap` back. Redraw the user's screen from `reply` afterward.